Model Context Protocol (MCP) client configuration files live in known locations on each platform. An organization's endpoint management tooling can therefore collect them from managed machines, and it should do so continuously. The collected files form a live inventory of local MCP servers that shows who is running what, at which version and from which source, including servers that users installed without involving an administrator.